**I've always merged back-to-back user messages by hand, because I believed the Claude Messages API demands strict user/assistant alternation. Do I need that code?**

You can drop it. The Claude Messages API accepts consecutive messages with the same role and combines them into a single turn. When someone sends two lines before getting a reply, both can go in as separate entries, as in this TypeScript SDK example:

```typescript
const messages: Anthropic.MessageParam[] = [
  { role: "user", content: "My name is Alice." },
  { role: "user", content: "What's my name?" },
];
```

Those two entries are treated as one user turn. One ordering rule does remain: the array has to start with a message whose role is `user`.